`https://mcp.notion.com/mcp` is the address through which the Field monitor agent in Claude Managed Agents reaches Notion, where it files its digest page. The quickstart registers this address as an MCP server of `type: url` and gives it the name `notion`. That declaration is a list item in the `agent.md` frontmatter, placed under the key `mcp_servers`:

```yaml
mcp_servers:
  - name: notion
    type: url
    url: https://mcp.notion.com/mcp
```